**The streaming call on a thread helper, and why to finish reading**

`thread.stream(...)` delivers a turn as a stream on the Claude SDK helper for message threads (beta header `message-threads-2026-08-12`). The helper records the response only when `message_stop` arrives, which is the reason to consume the stream completely. C# has one more detail: nothing is sent until your code starts reading.

```text
C#:      thread.SendStreaming(...)
Go:      thread.SendStreaming(ctx, params)
Java:    thread.sendStreaming(...)
PHP:     $thread->sendStream(...)
Others:  thread.stream(...)
```